Permission rules in Claude Code that have text after the closing parenthesis, such as `Bash(ls) x`, never matched anything. Version 2.1.260 changed them to be reported as invalid settings instead of being silently ignored. That release also improved the settings error for rules like this one:

```
Edit(C:\dir\(name)\**)
```

Here `\(` is read as an escaped parenthesis rather than a path separator, and the error now suggests an unambiguous spelling.